When a person asks for a finished top-down room plan, the Interior Design AI plugin in the Claude marketplace has a skill meant for that request. It tells Claude to create the completed file using MegaScenes and then hand the person a link to that file. The skill that carries these instructions is called `room-plan-composition-megascenes`.